Explanatory Output Style appears in the Claude marketplace under two categories, Engineering and Code. Its developer tier is Verified. In the marketplace, a Verified plugin is one that comes from a developer whose identity Anthropic has verified, and this applies to Explanatory Output Style, the plugin that adds educational insights about implementation choices and codebase patterns to Claude's responses.